"Join meeting failed", "Joining meeting timeout" and "Browser doesn't support gallery view" are common Zoom Meeting SDK Web complaints covered by the Zoom plugin for Claude in Anthropic's knowledge-work-plugins repository. The plugin's checklist says to confirm `crossOriginIsolated` / SharedArrayBuffer requirements if the app uses features that need them. It also says to confirm HTTPS with correct COOP/COEP headers when those are required, and to confirm that ad blockers, CSP or corporate proxies are not blocking Zoom assets.